**I've written plenty of initiations and want to compare house standards. Which tables does Anthropic's initiating-coverage skill insist on, and how big are they?**

The Task 5 quality checklist in the initiating-coverage skill, from the anthropics/financial-services repository, names seven tables. Three come with sizes: a full income statement of 40-50 line items, revenue by product at 20-30 rows, and revenue by geography at 15-20 rows. The other four are the Page 1 financial summary, comparable companies with a statistical summary, DCF assumptions, and a scenario comparison. On top of those seven, the checklist asks for 5-13 additional tables, which brings the report to 12-20 in total.